A user of the FDE App plugin who wants to know the next step for a company, the plugin's capabilities, or how to carry out a task with it has a component for that purpose. Its answers come from the contents of the library and the follow-ups due, as the Claude marketplace listing describes it. The component is called "help".